About 2 inches is the length Claude is instructed to give a fill-in blank that takes a single word, while a blank for a phrase runs to the end of the line, and younger students get longer ones. The reasoning is that students actually write in the gap, so it has to fit the words they will put there instead of merely marking a spot. This guidance for printed worksheets is part of `k12-lesson-differentiation`, an agent skill included with Claude for Teachers.